**We assemble Claude requests dynamically in Ruby, and working out which block comes last so we can tag it for caching is fiddly. Can the placement be handled for us?**

Yes. In the Anthropic Ruby SDK, `messages.create` takes a top-level `cache_control:` parameter, a sibling of `model:` and `messages:`. When you pass it there, the prompt cache marker is placed automatically on the last cacheable block of the request, so your code doesn't need to find that block.

```ruby
message = client.messages.create(
  model: :"claude-opus-5-6",
  max_tokens: 16000,
  cache_control: { type: "ephemeral" },
  system_: [{ type: "text", text: long_system_prompt }],
  messages: [{ role: "user", content: "Summarize the key points" }]
)
```

Setting `cache_control` on a block by hand, such as the last block of `system_:`, remains the option when you want to choose the position yourself.